An internal support bot written by Mei shows "Something went wrong" for every failure. She had been searching reply text for keywords to guess the cause.

The TypeScript Agent SDK gives her a fixed set of values instead. An `SDKAssistantMessage`, the assistant's response message, has an optional `error` field of type `SDKAssistantMessageError`. It is one of `'authentication_failed'`, `'oauth_org_not_allowed'`, `'account_on_hold'`, `'billing_error'`, `'rate_limit'`, `'overloaded'`, `'invalid_request'`, `'model_not_found'`, `'server_error'`, `'max_output_tokens'`, `'cloud_credential_error'` or `'unknown'`.

One value covers more than its name suggests: `'model_not_found'` means the selected model doesn't exist or isn't available to your account or deployment. A correctly spelled model name can therefore still produce it, and Mei's wording should mention both causes.

```typescript
if (message.type === "assistant" && message.error === "model_not_found") {
  console.log("Model does not exist or is unavailable to this account or deployment");
}
```